# How to read JWKS polling state with Terraform

This procedure uses the `anthropic_federation_issuer` data source from the Anthropic Terraform provider, which is in public beta. The data source describes an external OIDC identity provider that an organization has registered and trusts for the RFC 7523 jwt-bearer grant. Anthropic polls such issuers for their JWKS (JSON Web Key Set, the signing keys), and the data source reports how that polling is going.

**Step 1.** Declare the provider with its source address, `anthropics/anthropic`.

**Step 2.** Supply `federation_issuer_id`, a String holding the issuer's ID. It is the only required argument. Every other attribute, including `id`, `name`, `issuer_url`, `jwks` and `poll_status`, is read-only.

```hcl
terraform {
  required_providers {
    anthropic = {
      source = "anthropics/anthropic"
    }
  }
}

variable "federation_issuer_id" {
  type = string
}

data "anthropic_federation_issuer" "example" {
  federation_issuer_id = var.federation_issuer_id
}

output "poll_status" {
  value = data.anthropic_federation_issuer.example.poll_status
}
```

**Step 3.** Read the three fields of `poll_status`:

- `consecutive_failures` counts fetch failures in a row since the last success.
- `last_fetched_at` gives the time at which the last successful fetch completed.
- `next_poll_at` gives the scheduled time of the next fetch and is null if polling is paused.

**Step 4.** Allow for a null result. `poll_status` is live state, populated on single-issuer retrieval and on list responses, archived issuers included. It is typically null for issuers with inline keys, which are not polled. It is also typically null when poll status is temporarily unavailable or when polling has not started yet.